Which workspace does the agent live in? Answer that before asking Claude Code to review a Claude Managed Agents (beta) agent against Anthropic's security guide, since the review reads the agent through a command-line tool that has to be set up for the agent's workspace beforehand. The tool is the `ant` CLI, and its setup is shown in the CLI quickstart. With `ant` ready and Claude Code on a current version, run the bundled `claude-api` skill's subcommand:

```text
/claude-api managed-agents-secure
```